Small business owners do not have spare evenings, and drafting a complete response to a request for proposals (RFP) that they are disqualified from wastes one. For that reason Claude is instructed to compare the RFP's mandatory qualifications, such as licenses, bonding or insurance limits, with what the owner can meet before any writing starts, and to report a shortfall at once. The proposal-builder skill in Anthropic's Small Business plugin calls this step a go/no-go.